**For years I've treated caching, streaming and limits as plumbing that needs no quality testing. Does that hold for Claude API latency work?**

It doesn't. All three face the same bar as any other latency change, because every workload differs. Describing one of them as "free" or "safe" is a mistake until your project's eval, the test set that scores answer quality, shows that quality held on that particular workload. Calling the change a win takes a second piece of evidence: a measurement showing that the wait fell. With no eval available, such a change remains a proposal, and its timings are labeled "quality not checked". In the meantime, you can say "least likely to change the answers" and name the check that would confirm it.